**I've built against plenty of REST APIs, so I assume changing a Claude API service account is a PATCH or PUT on its ID?**

That assumption is mistaken: the Update Service Account operation in the Claude API's beta organization endpoints uses POST. It goes to the same path you use to retrieve a single account, with GET for reading and POST for updating:

```
GET /v1/organizations/service_accounts/{service_account_id}
POST /v1/organizations/service_accounts/{service_account_id}
```

Replace `{service_account_id}` with the ID of the account in question. Whether you are fetching or updating, the request needs an OAuth access token with the `org:admin` scope. An Admin API key won't be accepted for either call.